Dense interfaces are easier to work with when the model can examine one region of the screen at higher resolution before it clicks. Claude 4.6 and 4.7 models can do this in computer use once the developer adds a setting to the tool configuration:

```python
{
    "type": "computer_20251124",
    "name": "computer",
    "display_width_px": 1280,
    "display_height_px": 720,
    "enable_zoom": True
}
```

The last line, `"enable_zoom": True`, turns on the zoom capability that Anthropic advises for dense UIs in its computer and browser use guide dated May 13, 2026.